Anthropic's pricing page is the place to find the most up-to-date prices for the Claude API. The Claude Help Center article "How can I learn more about Claude API pricing?", dated March 16, 2026, gives no price figures of its own and refers readers to the pricing page for current rates. That article sits in the "Pricing and billing" group of the Help Center's "Claude API and Console" collection.